**After upgrading `@anthropic-ai/sdk`: symptoms and explanations**

These entries cover surprises that can follow a version change of the Anthropic TypeScript SDK, the library for calling the Claude API from TypeScript or JavaScript.

**Symptom: a minor upgrade produces type errors at compile time.**
The package generally observes SemVer (semantic versioning), but it reserves some incompatible changes for minor versions. One of them is a change that affects static types only and doesn't break runtime behavior. If that is the cause, adjust your type annotations.

**Symptom: code that used an undocumented part of the library broke in a minor release.**
Internals that are technically public, yet never intended or documented for external use, are a second exception. A third exception covers changes that aren't expected to impact the vast majority of users in practice, so an unusual usage pattern can also be affected by a minor version.

**Symptom: requests aren't using API version `2026-10-21`.**
Look at the installed SDK version. Each Claude API request uses an API version, and this SDK sends requests with the one that was current at the release of its major version. No release before 1.0.0 uses `2026-10-21`; 1.0.0 is the first.

```bash
npm install @anthropic-ai/sdk@1.0.0
```

**Question: will a minor upgrade move the application to a new API version?**
It won't, because the API version is tied to the major version of the SDK. The route to a new API version is a major upgrade, so plan a major bump as a possible API version migration as well as a library update.